Sending protected health information (PHI) to Claude from an organization's own code takes more than a signature. Once the Primary Owner has signed Anthropic's Business Associate Agreement (BAA), the capability still has to be switched on, which is arranged by contacting the Sales team or the organization's Anthropic contact. Some features remain outside the BAA, and the Implementation Guide shows which are eligible and which are not. These requirements apply to Anthropic's first-party API, also called the 1P API.